**What the spend by project or tag page adds up**

The spend by project or tag page in claude.ai shows Claude Enterprise totals per tag value once you group by a tag key such as `team`. It is under **Organization settings**, at `https://claude.ai/admin-settings/usage/projects`. Its totals cover tags on chats and sessions as well as project tags. An organization can also pull usage and cost by project tag into its own systems, and those reports can include chat and session tags too.